Canned network replies let a board-game rules helper run its tests without contacting Claude. The developer plans to move from the 0.x `anthropic` Python SDK to 1.x and assumes those stand-ins will carry on working, since no test file calls anything that was removed.

That assumption is unsafe. Many HTTP mocking tools work by patching the `httpx` library, and SDK 1.x sends its requests through `httpx2`, the maintained fork of `httpx`. A mock that patches `httpx` silently stops seeing SDK traffic after the upgrade, with no warning that it has been bypassed.

The affected tests can be found before the upgrade:

```bash
rg -n -F -e 'respx' -e 'pytest_httpx' -e 'httpx_mock' \
  -e 'vcr' -e 'MockTransport'
```

Tests that mock Claude traffic are edited so that they still check something meaningful. Mocks for other services that the project still calls through `httpx` are unrelated to the SDK upgrade.